**`anthropic-beta` values by API**

`anthropic-beta` is the header that opts a Claude API request in to a beta, and its required value varies with the API being called:

| API | `anthropic-beta` value |
| --- | --- |
| Agents, environments, sessions, vaults, deployments, deployment runs | `managed-agents-2026-04-01` |
| Memory stores | `agent-memory-2026-07-22` |
| Files API, Skills API | none, as both are out of beta |

The first two rows belong to Claude Managed Agents (beta), and the SDK fills in those values automatically. Putting both values on a memory store request produces a 400.